**DJ-plaintiff risk and relationship risk**

DJ-plaintiff risk is a high, medium or low rating, with a one-sentence reason, in the counterparty diligence of Anthropic's ip-legal cease-desist skill. It asks whether the counterparty's size, IP portfolio, litigation history, counsel and forum make it likely to welcome a cease-and-desist letter as an invitation to file a declaratory-judgment (DJ) action in a forum of its choosing. Relationship risk, a separate item, covers whether the sender is the counterparty's customer, whether the two share investors, and whether the counterparty is a potential acquirer or partner.